A nightly Ruby job has Claude reconcile warehouse stock counts, and the developer wants the job to halt the moment any lookup fails. By default, the beta tool runner in the Claude API's Ruby SDK, which executes tools for Claude, passes errors back to Claude as results flagged `is_error`.

To catch them first, step the runner created by `client.beta.messages.tool_runner(...)` one turn at a time and inspect the last message, where the turn's results have been appended:

```ruby
loop do
  message = runner.next_message
  break unless message

  tool_results = runner.params[:messages].last

  if tool_results && tool_results[:role] == :user && tool_results[:content].is_a?(Array)
    tool_results[:content].each do |block|
      if block[:type] == :tool_result && block[:is_error]
        raise "Tool failed: #{block[:content]}"
      end
    end
  end

  puts message.content
  break if message.stop_reason != :tool_use
end
```

Raising stops the loop before the next request. Logging the error instead and continuing leaves Claude to handle it. The loop ends when the message is nil or its stop reason is no longer `:tool_use`.